A bookkeeper for a travel agency has just added an economic data plugin to Claude. Before asking anything that matters, she wants to know whether the link to the data service is working at all.

The FXMacroData plugin for Claude has a command for exactly this step:

```
/connection-check
```

It checks two things. The first is the hosted FXMacroData connection; the plugin's connector points at mcp.fxmacrodata.com. The second is what the plugin's marketplace listing calls the "no-key USD catalogue". Of the six slash commands in the plugin, this is the one concerned with the connection itself, while the other five deal with research, briefs and release reviews. The bookkeeper can run `/connection-check` first and then move on to her currency questions.